Anthropic's stance on safety and ethics was what attracted Thomson Reuters' technology chief to the company early on, because it matched what he called Thomson Reuters' "core ideologies." That account comes from Joel Hron, CTO at Thomson Reuters, in Anthropic's case study. This alignment of values was one of three reasons given for Thomson Reuters choosing to deploy Claude in Amazon Bedrock.